**Q: In Anthropic's TDD walkthrough for Claude Code, you ask for the tests first and expect them to fail, correct?**

Correct. The test-driven development example in Anthropic's guide "Scaling agentic coding across your organization" opens with Step 1, "Define requirements with Claude Code". The requirements take the form of a request for tests, and Claude Code is asked to "Create comprehensive tests for a user authentication system with registration, login, password reset, and JWT token management". Claude Code responds with a pytest file. Step 2 is titled "Run tests (they should fail)". Failure is the expected result at that point because the implementation of the authentication system doesn't exist yet. The implementation is generated afterward, with a request to make the existing tests pass.